A developer might pre-declare a plugin's tools as deferred, expecting them to lie dormant until the plugin connects. That expectation fails in one Claude API configuration, where deferred entries are discoverable and callable before they are ready. There, the definitions must wait outside `tools`, and each is appended with `defer_loading: true` plus a `tool_addition` block (beta `mid-conversation-tool-changes-2026-07-01`) only once it works, an addition that does not disturb preserved thinking, the check on earlier reasoning used by models like Sonnet 5.5+. The configuration in question is any request that includes the tool search tool.